**Q: Suppose the alignment check shows our historian is a few minutes off and nobody knew. Correct for it and move on?**

Report it as well. The time-alignment reference of the `root-cause-capa` skill, in the Claude for Manufacturing plugin, treats an observed clock skew as a finding in itself. If the alignment check turns up a drift nobody knew about, the reference says it is worth reporting to the plant's IT independently of the investigation.

The damage reaches beyond one root cause case. According to the reference, a historian running several minutes off has been quietly corrupting every correlation anyone has drawn from it, including the ones drawn by hand in spreadsheets.